Jun operates a gateway in front of a company's tool server and needs one of the call's argument values to be visible in the HTTP headers. His workaround is asking every client team to copy that value into a header by hand. The Model Context Protocol (MCP) 2026-07-28 schema offers a declarative route. A `Tool` describes its parameters in `inputSchema`, and the schema of an individual property there may carry an `x-mcp-header` annotation. The annotation mirrors that argument's value into an HTTP header. It is defined for the Streamable HTTP transport, so it fits Jun's case only if the server is reached that way. The rules for what makes the annotation valid and how the value is extracted are set by the Streamable HTTP transport specification, which Jun should follow when adding `x-mcp-header` to the property.